The orchestrator in the orchestrator-workers pattern is the LLM that receives a task, analyzes which approaches would be valuable and writes subtask descriptions for worker LLMs. It might not break the task down optimally, which the Claude Cookbook recipe of December 19, 2024 notes as one of the pattern's failure modes. Because of that risk, the recipe describes prompt engineering as critical when building on this pattern.